**Stitching five separate Terraform outputs into a Managed Agents session call is getting tedious. Can Terraform just give me the finished payload?**

It can, and Anthropic's provider repository shows how. The `managed-agents/coding-agent` example in `anthropics/terraform-provider-anthropic` on GitHub renders the whole request body as a single output named `session_request`. In that example, you print it with:

```bash
terraform output -raw session_request
```

The printed body can be passed to the SDK's method for creating a session. The `session_request` output is defined by that example's configuration, so use the example as a model for your own. Terraform only renders the body, because sessions aren't resources in the provider.